For team messaging, the design plugin in Anthropic's knowledge-work-plugins repository comes with the Slack MCP server, a connector between Slack and the plugin. Teams that talk in Microsoft Teams have it listed as the other option, although it is not an included server. Both products fall under the same connector category, chat, which the plugin's files reference with the placeholder `~~chat` instead of a product name.